# Design Note: A Repeatable Renewal Process with Claude, Claude for Excel and Skills

**Goal.** Run each loan renewal in a portfolio through the same steps with Claude, from deal documents to an updated spread (the Excel underwriting model).

**Inputs.** Claude needs the underwriting workbook, the borrower's financial statements and the covenant package. There are two ways to provide them: drag the files in, or grant Claude access to the deal folder in the Claude desktop app.

**The first conversation stays useful.** After the initial analysis in Claude Cowork, an analyst can return to that conversation and ask how leverage, coverage and working capital compare with the last review. Claude can also pressure-test a single input, such as a revenue growth rate, against what the borrower said in its own commentary.

**The move to Excel needs an explicit handoff.** Because Claude for Excel opens a separate conversation, the earlier findings do not arrive automatically. The process therefore includes a request for a one-paragraph brief holding cell references and policy exceptions, which is pasted into the sidebar while the workbook is open. An example, where FCCR is the fixed charge coverage ratio:

```text
FY25 spread done. FCCR at 1.18x fails 1.20x — driver is the equipment lease. Walk me through FCCR!D14, then build me a covenant cushion view at +/- 5% revenue and +/- 100bp on the lease assumption.
```

**Reuse comes after one successful deal.** Renewal underwriting repeats an identical loop every cycle. Once the workflow has worked for one borrower, the analyst asks Claude to save it as a skill, a stored procedure that Claude can follow again, and the portfolio's next renewal goes through the same steps.